A tool argument such as `"=?base64?literal?="` contains only plain ASCII, yet in a header it would look like a value that is already encoded. A Model Context Protocol (MCP) client on the Streamable HTTP transport MUST remove that ambiguity by Base64-encoding the argument anyway:

```text
Mcp-Param-Val: =?base64?PT9iYXNlNjQ/bGl0ZXJhbD89?=
```

The obligation covers every plain-ASCII value that begins with `=?base64?` and finishes with `?=`. SEP-2243, created 2026-02-04 and preserved in Final status as a historical record, calls this shape the sentinel pattern in its rules for `Mcp-Param-{Name}` headers.